A school district's developer keeps a note on her desktop grade-import agent: "Old tool definition is fine on Amazon Bedrock." The note was true for Claude Sonnet 5.5, but after she selects Claude Sonnet 5.6, each request comes back with a 400.

The Bedrock exception ends with these versions. Claude Opus 5.6 and Claude Sonnet 5.6 need the computer toolset for computer use, the feature through which Claude works a desktop with screenshots, mouse and keyboard. The earlier computer use tools, such as `computer_20251124`, return a 400 on both models, on Amazon Bedrock as well.

She replaces the old entry with the toolset, leaving out `name`, `display_width_px`, `display_height_px` and the `computer-use-2025-11-24` beta:

```json
{"type": "computer_toolset_20260801"}
```

Her executor now takes the action from the `tool_use` block's `name`, and each `tool_result` carries `"toolset_name": "computer"`.